**`forceLoginOrgUUID` compared with the shadow IT setting**

`forceLoginOrgUUID`, set through mobile device management (MDM), blocks personal accounts and other organizations in Claude Desktop before anyone signs in. That is its advantage over the Enterprise plan's beta organization setting "Limit Claude Desktop to allowed organizations (shadow IT)," which takes effect on a computer only after a member has signed in there. Owners who use that organization setting and allow more than one organization need to set the same list of allowed organizations in each organization.